**Where the research-focusing instruction applies**

The research-focusing instruction is system prompt text that counters a tendency of Claude Opus 5.6: on some tasks with search or document tools, it can read more than Claude Opus 5.5 does, occasionally beyond what the task needs. The instruction goes at the start of the system prompt, and only when the over-reading has been observed in work other than coding. It isn't recommended for coding.

```text
Keep each tool output small. Use narrow search terms and print only the few lines or the one section you need. Widen only if the first look misses. The reader sees only your final answer, not your research, so anything you found and left out is lost to them.
```